Priority Tier was the one exception to feature parity when Claude Sonnet 5 (`claude-sonnet-5`) launched on June 30, 2026. It was not available on the new model, which otherwise supported the same set of tools and platform features as Claude Sonnet 4.6. Claude Sonnet 5 also used a new tokenizer, the component that splits text into tokens. It produced approximately 30% more tokens for the same text, with the exact increase depending on content and workload shape.